# Decision guide: supplying credentials to Claude API clients

How a credential reaches the Claude API depends on what you hold and what sits between your code and the API. A wrong setup generally shows up as 401 `authentication_error`.

**You have an API key.** Set the `ANTHROPIC_API_KEY` environment variable.

**You would rather log in.** Run `ant auth login` with the `ant` CLI, then leave the SDK client constructor empty.

**You have both a key and a token in your environment.** Pick one. With `ANTHROPIC_API_KEY` and `ANTHROPIC_AUTH_TOKEN` set together, the API key takes precedence over the token, and some older Anthropic SDK majors send both headers. A valid token does not rescue a stale key, and the request still gets a 401. Unset whichever variable you do not intend to use:

```bash
# to use the API key
unset ANTHROPIC_AUTH_TOKEN

# or, to use the token
unset ANTHROPIC_API_KEY
```

**Your traffic passes through a proxy or gateway.** Find out which header it reads. SDK and `ant` releases whose default API version is `2026-10-21` send the key as `Authorization: Bearer`, although Microsoft Foundry clients do not. A gateway that looks only at `X-Api-Key` causes a 401 for the clients that send the key in `Authorization`. Update the gateway so that it reads `Authorization`.

**You are writing error handling for a missing credential.** Do not rely on a 401 handler when using the Anthropic Python or TypeScript SDK. If no credential is configured, these SDKs fail before any request is sent, so no 401 response exists to be caught. A request that does reach the API without an `x-api-key` or `Authorization` header is answered with a 401.